**Connectors in Claude Cowork**

Connectors let Claude work directly with your systems in Claude Cowork. The setup is one connector per tool: for each tool you want Claude to use, you add its connector. An "Ask the Company" agent for engineers, for example, uses Confluence (through the Atlassian connector), GitHub and optionally Snowflake. The permissions and access that Claude has to these systems remain under your control.